**We already federate Azure VMs with the Claude API. Will the Entra token from an AKS pod have different claims?**

The claim shape is the same. With Entra Workload Identity on Azure Kubernetes Service (AKS), the v2.0 token returned by the `client_credentials` exchange decodes like a managed identity token:

```json
{
  "iss": "https://login.microsoftonline.com/<TENANT_ID>/v2.0",
  "sub": "9f8e7d6c-1a2b-3c4d-5e6f-...",
  "aud": "<APP_ID>",
  "oid": "9f8e7d6c-1a2b-3c4d-5e6f-...",
  "tid": "<TENANT_ID>",
  "azp": "<IDENTITY_CLIENT_ID>",
  "ver": "2.0",
  "exp": 1775527120
}
```

Both `sub` and `oid` hold the managed identity's object ID. The `aud` claim is the client ID of the app registration representing the Claude API audience, and `tid` is your tenant ID. In `azp` you get the managed identity's client ID, the same value as `AZURE_CLIENT_ID` in the pod. This is the token your Anthropic federation rule evaluates.